**Q: Thinking tokens on Claude Opus 4.6 are eating our budget, and users complain about the wait. What are my levers?**

You have two. Claude Opus 4.6 sometimes thinks extensively, which inflates thinking tokens and slows the response. The first lever is the `effort` setting: lowering it reduces overall thinking and token usage. The second is an explicit instruction that constrains the model's reasoning by telling it to settle on a plan:

```text
When you're deciding how to approach a problem, choose an approach and commit to it.
Avoid revisiting decisions unless you encounter new information that directly
contradicts your reasoning. If you're weighing two approaches, pick one and see it
through. You can always course-correct later if the chosen approach fails.
```

The prompt still lets Claude Opus 4.6 change course when new information directly contradicts its reasoning.